**Do I have to restate the whole task when the agent stalls?**

*Still learning this. Far into a long session, Claude Fable 5 announced its next step and ended the turn. I retyped all my requirements. Was that necessary?*

It wasn't. What you saw is early stopping, a rare Claude Fable 5 behavior deep into long sessions: it writes something like "I'll now run X" without making the tool call, or asks permission when it already has enough to go on. Replying "continue" or "go ahead and do it end to end" gets it moving. A checkpoint instruction then spells out when pausing is appropriate:

```text
Pause for the user only when the work genuinely requires them: a destructive or irreversible action, a real scope change, or input that only they can provide. If you hit one of these, ask and end the turn, rather than ending on a promise.
```